The `hooks` block in a Claude Code settings file is where a hook is created. A hook is a user-defined shell command that Claude Code runs at a specific point in its lifecycle. One settings file that can hold the block is `~/.claude/settings.json`; if that file doesn't exist yet, create it. Writing the block by hand is optional, since Claude can write the hook when you describe what you want in the Claude Code CLI.